**I retrieved my Message Batch and expected Claude's answers to be in that response, but all I see is status info and counts. Where is the actual output?**

The retrieve call doesn't hand you the results directly. In the Claude API's Message Batches API, the response from `GET /v1/messages/batches/{message_batch_id}` contains a field named `results_url`, and you access the results by making a second request to the URL in that field.

For a batch with the ID `msgbatch_013Zva2CMHLNnXjNJJKqJ2EF`, the field looks like this:

```json
"results_url": "https://api.anthropic.com/v1/messages/batches/msgbatch_013Zva2CMHLNnXjNJJKqJ2EF/results"
```

Here the URL takes the form `https://api.anthropic.com/v1/messages/batches/{message_batch_id}/results`. So the flow has two steps: retrieve the batch, read `results_url` from the response, then request that URL.